Claude Code may pause for your approval before it runs certain skills, the reusable prompt-based workflows that extend Claude. A prompt can appear when the skill is supplied by an MCP server, or when the skill sets any of `hooks`, `allowed-tools`, or `disallowed-tools`. The request comes from the built-in tool responsible for executing skills, whose name in permission rules and hook matchers is `Skill`.